With `read:compliance_activities` selected, a Compliance Access Key can read the Activity Feed of Claude's Compliance API. How many organizations' events it reads depends on the key's coverage. A key covering a Claude Enterprise parent organization reads events for the parent and for all of its linked organizations, which are the workload organizations beneath it. The scope is enough by itself for an audit pipeline that does nothing except read the Activity Feed.